A franchise consultant is advising a home care owner whose phones go unanswered after the office closes. The owner asks whether picking up those calls would change revenue at all.

The consultant can point to Anthropic's case study on Zingage, the Claude-powered AI agent platform for home care agencies. It reports that a private pay agency, a Senior Helpers franchise, grew its biweekly revenue by 35% within six months of deploying Zingage, from $96K to $130K. The study attributes the growth to response time: answering every client inquiry immediately, including after hours, captured business that previously went to voicemail or to a competitor. The figure describes that one franchise, and the dollar amounts are per two-week period.